By default, a Claude Code slash command takes its tool permissions from the conversation in which it runs. An author who wants to narrow that set, or to state exactly which tools the command may use, can add one optional line to the YAML metadata between the `---` markers at the top of the command file. The field for this is `allowed-tools`, documented in the plugin-dev plugin's frontmatter reference.

```yaml
allowed-tools: Read
```